Hoping to speed up a newsroom fact-checking agent on `claude-fable-5-1`, an editor-developer lists everything slow: a server tool, an archive reached through the MCP connector, lookups made by code that Claude writes, and her own `scan_footage` tool. She would like Claude to move on while each one is pending.

Async tools on the Claude Messages API (Claude Opus 4.8 and newer) do this for only one item on the list. An async call is one that the application first answers with a `tool_result` marked `status: "running"`, and its tool must be a custom tool that the request defines. Calls to a server tool or to a tool of the MCP connector can't be async. Neither can a call that Claude's code made through programmatic tool calling, nor a call to the wait tool. When Claude calls `scan_footage` directly, that call qualifies.